Before every biology unit, Mr. Okafor photographs a two-page textbook spread and then spends ten minutes cutting the picture into pieces: one for the main text, one for the cell diagram, one for the sidebar. He assumes the fine print is unreadable unless he zooms in.

He can skip that step with Claude Opus 5.5 in Claude Cowork. Opus 5.5 reads the small text and diagram labels of a photographed or scanned spread reliably, so the full spread works without cropping to the part he wants.

He checks that the model picker is set to Opus 5.5, attaches the whole photo with his standards, and gives his rules for each version. Claude reads the page, diagram and sidebar included. A short note returned with the files lists anything from the page that didn't fit.